**A tour of the widget's page in Claude for Android**

A custom widget that Claude builds for an Android home screen (beta on the Pro, Max, and Ultra plans) has its own page in the Claude app. Open it by tapping any part of the widget that isn't a button, or by tapping the widget in Artifacts.

**The Tell Claude what to change box.** Use it to request an edit or a repair. The chat where you made the widget serves the same purpose. When a widget fails to load or a new version can't be installed, you may be offered "Fix with Claude."

**The Permissions screen.** Tap the menu at the top of the page, then "Permissions," and turn off the switch to withdraw access to Claude or a connected app. The widget then stays paused until you tap "Allow" again. Withdrawing access deletes the saved data of a widget that uses a connected app or a scheduled task's data, so the Claude app asks before going ahead. For an outside website, take back access by deleting the widget.

**What sits outside the page.** You can also disconnect an app in Settings, which has these effects:

- A widget that uses the app loses its saved data.
- A widget whose scheduled task was set up to read that app loses its saved data too, although the task continues to run.
- Data that a task gathered from your other connected apps can stay until the widget is deleted.

Suppose a digest widget's task was set up to read two connected apps and you disconnect one. The task goes on running, and deleting it under Scheduled is what stops it.